Maintaining a decade-old library-lending system eats a solo developer's evenings, so he wants a reusable Claude helper for fixing bugs in it. Claude Managed Agents (beta) lets him define that helper as an agent with a name, a model, a system prompt and a toolset. The Rust call on `claude-opus-5-6` looks like this, with types from `anthropic::types::beta::agents`:

```rust
let toolset = BetaManagedAgentsAgentToolset20260401Params::new()
    .add_config(BetaManagedAgentsWebFetchToolConfigParams::new().enabled(false))
    .add_config(BetaManagedAgentsWebSearchToolConfigParams::new().enabled(false));
let params = AgentCreateParams::builder()
    .name("Coding Assistant")
    .model("claude-opus-5-6")
    .build()
    .system("You are a helpful coding assistant.")
    .add_tool(toolset);
let agent_id = client.beta().agents().create(params).await?.id;
```

Both web tools are disabled because the work does not need the web. The agent persists after creation, so he runs this once in setup and keeps `agent_id`. Defining the agent in version-controlled files synced with `ant apply` is the recommended alternative.